Terminal login setup for a self-hosted Claude Managed Agents server consists of four steps. The administrator handles the first pair: registering an application in the identity provider, then adding that application to the issuer entry, the provider's block under `auth.issuers` in the settings file. Each developer handles the second pair: logging in with `cma-server-admin login`, then pointing the `ant` CLI at the server by setting `ANTHROPIC_BASE_URL`. Afterward the developer uses `ant` under their own identity.